**I'd assumed that once Block picked up Claude Code in 2025, its engineers could mostly hand work off and step away. Was that how it went?**

Not at that stage, according to Bradley Axen, Block's Head of AI Capabilities. Speaking with Anthropic in October 2026, he said that Block saw the beginning of the change in 2025 with tools like Claude Code, but that at the time these required a lot more manual intervention. As models became more intelligent, he said, design and engineering work at Block shifted toward designing the migrations themselves, reviewing agent behavior, and building more customer-facing features, which "was always the goal." Axen called how Block builds things the biggest impact that AI has had on its work, adding that its effect couldn't be overstated.